**Kubernetes: what's the database backup command before upgrading self-hosted Claude Managed Agents?**

*Exact command, please. Sandboxes and servers are already stopped.*

Run these two commands from the directory that holds `cma-backup.agepub`, the public half of your `age` backup key:

```bash
set -o pipefail
PGSSLMODE=require pg_dump -d '<connection-string>' -Fc \
  | age -r "$(cat cma-backup.agepub)" -o cma_server-<old-version>.dump.age
```

Put the number of the release you're leaving in place of `<old-version>`. For `<connection-string>`, use your database's connection string from the server values file, without its password, since the command asks for that. The dump is piped into the `age` encryption tool, which writes the encrypted file.

You need `age` 1.4.0 or later. Your `pg_dump` should match the major version of the database server (16 or later), or a restore can fail. This form is for Kubernetes deployments; Docker Compose uses a different command.